**Pulling a cost report from the gateway**

*Can I get a whole quarter of spend out of the Claude apps gateway in one call?*

Not in one call. The cost report, `GET /v1/organizations/analytics/cost`, returns spend in USD cents for a range of up to 31 days from the `starting_at` timestamp, which is required. A quarter takes several requests. The endpoint requires gateway v2.1.317 or later.

```bash
curl -sS -G https://claude-gateway.internal.example.com/v1/organizations/analytics/cost \
  -H "x-api-key: $GATEWAY_ADMIN_WRITE_KEY" \
  --data-urlencode "starting_at=$STARTING_AT"
```

It also accepts `ending_at`, `time_bucket_width`, `group_by[]`, `actor_ids[]`, `rbac_group_ids[]`, `order_by`, `order`, `limit`, and `page`. Be aware that `actor_ids[]=` and `page=` travel in the query string, so any fronting proxy or load balancer captures them in its access logs.